An engineering manager notices that people on his team reopen huge, days-old Claude Code conversations without any idea of the expense. He wants a notice shown before the first request goes out.

A `SessionStart` hook, which runs when a session starts or resumes, can supply it in Claude Code v2.1.251 or later. The hook's JSON input gains four extra fields when two conditions hold: `source` (how the session started) is `"resume"` or `"fork"`, and the transcript contains at least one response from Claude.

```json
{
  "source": "resume",
  "seconds_since_last_response": 5400,
  "context_tokens": 182340,
  "prompt_cache_likely_expired": true,
  "estimated_cache_write_usd": 1.1396
}
```

These values, an excerpt for a session resumed 90 minutes after its last response, let the hook report what resuming a stale conversation costs, for example in a `systemMessage`.